Per-message effort, when appended to a Claude API conversation, leaves the prompt cache intact for tools, system prompt and messages. Three other changes between requests are equally safe for all three parts. One is setting a thinking or effort value explicitly to its default. Another is changing the thinking `display` setting. The last is adding guidance to the latest user message.